Besides its long-running menu-planning agent, a catering app makes quick one-off model calls to shorten dish descriptions for printed cards. After the team points its single SDK client at a self-hosted Claude Managed Agents server, menu planning works and every description call returns a `404` error.

The short calls use the Messages API, which lies outside Managed Agents. A self-hosted server answers requests to the Messages API, and to any other API outside Managed Agents, with `404`.

An application that needs both keeps two SDK clients. The first stays pointed at the self-hosted server and handles agents, sessions, and events. The second calls the Claude API or the server's inference provider, and the dish-description requests go through it. Any other call in the codebase that isn't part of Managed Agents should move to the second client too.